An on-call engineer has a guard script that screens the shell commands Claude Code runs: it refuses dangerous ones and waves safe ones through. She notices that Claude also starts shell commands with its Monitor tool, and wonders whether these slip past her script.

In Claude Code v2.1.314 or later, they don't. A `PreToolUse` or `PermissionRequest` hook with a `Bash` matcher also runs on shell commands that Claude starts with the Monitor tool. Matchers such as `Bash|PowerShell`, `^Bash$` and `Bash.*` count as `Bash` matchers too.

The hook's power over these commands is limited, though. It can deny a Monitor command or have Claude Code ask her about it, but its `allow` decision and its `updatedInput`, which rewrites the command, have no effect. For approving or rewriting, she needs to switch to a matcher that includes Monitor, such as `Bash|Monitor`.